**A second standard for authorization server metadata in MCP**

RFC 8414 is not the only standard that Model Context Protocol (MCP) authorization names for describing an authorization server, the service that logs users in and issues tokens for an MCP server over HTTP. MCP clients fetch such metadata to learn the server's endpoints and capabilities before sending the user to log in. The alternative to RFC 8414's Authorization Server Metadata is OpenID Connect Discovery 1.0.